# Lab exercise: a temperature tool for Claude in Ruby

**Goal.** Let Claude Opus 5.6 call Ruby code that converts temperatures, using the Anthropic Ruby SDK's tool helpers.

**Setup.** Confirm that the machine runs Ruby 3.2.0 or later, then run `bundle add anthropic` to put the gem in the `Gemfile`. Export `ANTHROPIC_API_KEY` so that the client finds its key.

**Step 1: describe the input.** An input schema is a structured data class that inherits from `Anthropic::BaseModel`. Each `required` line names a field and its type, and `Anthropic::InputSchema::EnumOf[...]` lists a fixed set of values.

**Step 2: write the tool.** Inherit from `Anthropic::BaseTool`, point `input_schema` at the class from step 1, and put the logic in `call`. The argument to `call` exposes each field as a method.

**Step 3: hand it to the tool runner.** The tool runner, reached through the beta namespace as `anthropic.beta.messages.tool_runner`, manages the tool execution loop automatically.

```ruby
anthropic = Anthropic::Client.new

class ConverterInput < Anthropic::BaseModel
  required :degrees, Float
  required :target, Anthropic::InputSchema::EnumOf[:celsius, :fahrenheit]
end

class Converter < Anthropic::BaseTool
  input_schema ConverterInput

  def call(expr)
    case expr.target
    when :celsius then (expr.degrees - 32) * 5 / 9
    when :fahrenheit then expr.degrees * 9 / 5 + 32
    else raise ArgumentError, "Unsupported target: #{expr.target}"
    end
  end
end

anthropic.beta.messages.tool_runner(
  model: Anthropic::Model::CLAUDE_OPUS_5_6,
  max_tokens: 1024,
  messages: [{role: "user", content: "What is 68 Fahrenheit in Celsius?"}],
  tools: [Converter.new]
).each_message { |message| puts message.content }
```

**Check your work.** The `tools` array should hold `Converter.new`, an instance of the tool class. The block given to `each_message` receives each message and prints its content.